**Can I continue a GHES cloud session locally? From any directory?**

You can continue it locally, but not from just anywhere. Claude Code's teleport feature pulls a cloud session into your local terminal:

```bash
claude --teleport
```

Before it loads the session history, teleport verifies that you're in a checkout of the same GitHub Enterprise Server (GHES) repository that the cloud session uses. If the session is working on `platform/api-service` from `github.example.com`, change into your local clone of that repository first and run the command there. Teleport is supported for GHES repositories, and GHES support itself is available on Team and Enterprise plans.